**How a prepaid account stops sharing Claude Code sessions**

To stop sharing Claude Code sessions with Anthropic, an organization on prepaid billing relies on an admin whom it has authorized to enter into agreements. The admin opens Settings > Privacy controls in Claude Console and clicks "Leave" in the section for the Development Partner Program, the voluntary program behind the sharing. This ends participation, but Anthropic keeps what the organization already provided for up to two years.